Rahul's startup sends transcription bots into customers' Zoom meetings. With dozens running, two problems keep surfacing: deciding which bot goes to which meeting, and finding out when one has silently stopped working.

The meeting-bots guide in the partner-built Zoom plugin for Claude addresses both among its scaling recommendations. For queue management, it advises using a message queue, naming Redis and RabbitMQ, to handle bot assignments. This fits the guide's note that an SDK limitation allows one bot instance per meeting, so every meeting has to be matched to its own bot. For health monitoring, the guide recommends implementing heartbeat checks for bot instances. Rahul puts incoming meeting assignments on a Redis or RabbitMQ queue and adds a heartbeat check to each running bot.